**An inventory lookup that starts far too late**

Kofi maintains the stock-lookup tool for a bicycle wholesaler's ordering agent. His client waits for the session to go quiet before running it, and some lookups hang for minutes.

With Managed Agents on Amazon Bedrock (beta Claude API), a custom tool is one that the client runs, and the session stream announces each call with a `BetaManagedAgentsAgentCustomToolUseEvent`. When that event includes `evaluated_permission`, Kofi's client should act as soon as it arrives, without waiting for `session.status_idle`:

- On `allow`, it runs the tool and sends `user.custom_tool_result`.
- On `ask`, it sends `user.tool_confirmation`, the event that approves or denies a pending execution.
- On `deny`, it does not run the tool.

The session stays `running` while it has other work, so an idle event for the call can come much later, or never. Calls lacking `evaluated_permission` differ: they wait until `session.status_idle` lists their id in `stop_reason.event_ids`.